Judging whether a campaign worked depends on what kind of campaign it was. An awareness campaign, a lead generation campaign, a product launch campaign, a retention/engagement campaign and an event/webinar campaign are each given a separate list of measures. Those five lists appear under the heading Success Metrics by Campaign Type in the campaign-plan skill of the marketing plugin that Anthropic publishes in anthropics/knowledge-work-plugins.